**I assume I can push contacts into any HubSpot list through the API once I have its ID. Any catch?**

There is one: adding and removing members works only on MANUAL and SNAPSHOT lists, not on DYNAMIC ones. HubSpot Lists (v3) group contacts, companies and other records for marketing segmentation, and the HubSpot plugin's API reference in anthropics/claude-tag-plugins documents these calls:

```
POST /crm/v3/lists/search
GET  /crm/v3/lists/{listId}/memberships
PUT  /crm/v3/lists/{listId}/memberships/add
PUT  /crm/v3/lists/{listId}/memberships/remove
```

The search finds lists by name with the body `{query, offset, count}`. The memberships `GET` returns the record IDs in a list. Both `PUT` calls take the body `[recordId, ...]`.